`POST /marketing/v3/social/posts` creates a HubSpot social post in the workflow of the canva-creator skill, part of Anthropic's small-business plugin. The skill's HubSpot staging reference calls it once per content-calendar row. The body sends `campaignId`, `channelId`, `content.body` (the approved caption), `scheduledAt`, `attachments` with a `url`, and `status`:

```
POST /marketing/v3/social/posts
{
  "campaignId": "<campaign_id>",
  "channelId":  "<hubspot_channel_id>",
  "content": {
    "body": "<approved caption text>"
  },
  "scheduledAt": "2026-06-03T10:00:00Z",
  "attachments": [
    {
      "url": "<canva_export_png_url>"
    }
  ],
  "status": "SCHEDULED"
}
```